Does a key that can call Claude in several places spread its output across all of them? In a Claude Console organization it does not. A Developer API key can cover one workspace or more than one, but an individual request runs in just one of them. Any batch or file created by that request remains in the workspace where the request ran.